**Q: We've written a bunch of Claude Code skills and they live in our repo. I was about to upload them one by one to the Skills API so our Managed Agents can use them. Is that the right move?**

For skills already kept at `.claude/skills/<skill-name>/SKILL.md`, mounting the repository is the better fit. Uploading each one to the Skills API and pinning versions on every agent repeats work your team has already done, and the uploaded copies drift as soon as someone edits the repo.

Claude Managed Agents (beta `managed-agents-2026-04-01`) can use the skills where they are, versioned next to the code they describe. Mount the GitHub repository in a session, and its root `.claude/skills/` directory is scanned at session start. This requires an Anthropic-hosted `anthropic_cloud` environment, because self-hosted sandboxes don't clone GitHub repositories.